Parallel agent workflows, where several agents work simultaneously and their outputs are merged, are illustrated by Anthropic with three examples. In automated evaluations, each agent checks different quality metrics. In code review, multiple agents examine different vulnerability categories. In document analysis, extraction of key themes, sentiment analysis, and factual verification run in parallel, and the insights are then combined.